Teams that catch the Claude API's monthly spend cap error (`enforced_spend_limit_reached`) in several languages need the right ending on the class name in each of the latest SDKs. Java, PHP and C# use `Exception`: the classes are `com.anthropic.models.EnforcedSpendLimitReachedException`, `Anthropic\EnforcedSpendLimitReachedException` and `Anthropic.Models.AnthropicEnforcedSpendLimitReachedException`, in that order. Ruby, TypeScript and Python use `Error`, which gives `Anthropic::EnforcedSpendLimitReachedError` in Ruby, `Anthropic.EnforcedSpendLimitReachedError` in TypeScript and `anthropic.EnforcedSpendLimitReachedError` in Python.